`Ctrl+X Ctrl+K` is Claude Code's shortcut for subagent control. It stops all background subagents running in the current session, and it has a second effect as well: artifact auto-replies are turned off for the rest of that session. The shortcut needs confirmation, which you give by pressing it twice within 3 seconds. It remains usable while a background subagent's permission prompt is open.